**hCaptcha and Cloudflare hosts for Claude Code sign-in**

`hcaptcha.com` and `*.hcaptcha.com` serve the hCaptcha check that runs in the browser used to sign in to Claude Code, for both claude.ai and Anthropic Console accounts. Blocking them can produce a "couldn't verify your browser" failure. `captcha.claudeusercontent.com` supports the same check for claude.ai accounts, and sign-in can fail without it. `challenges.cloudflare.com` serves Cloudflare browser checks that claude.ai can show before a page loads, including during sign-in. With that host blocked, the check doesn't finish and shows "Incompatible browser extension or network configuration".